"Stop apologizing twice in every reply," a hotel manager tells the coding agent that is tuning her Claude-powered review responder. The previous round had no such instruction, and the agent had to investigate why scores were low. Both rounds need a written record.

In eval hill-climbing (`/claude-api hillclimb`), that record is `vN/change.md`, one file per round, and it comes about in one of two ways. When the next step is unclear, a fresh analyzer subagent reads the train-split traces (the transcripts set aside for study) and returns a proposed change with a short rationale citing the specific traces behind it. That rationale is saved as `vN/change.md`. When the user has named a specific fix, as the manager did, or the last round's result points straight at one, the analyzer is skipped and the file is written directly.